**Ordering a training plan, onboarding path or reading list**

A manager arranging onboarding steps, a trainer laying out a program and a reader ordering books that build on one another all face the problem a teacher faces with a syllabus: some items must come first and others can move. The same technique serves all of them. Asking Claude which items depend on which produces a graph of the sequence, just as it does for course topics.